**Q: We want a binder that gets in the way of the target's natural partner. How does binder-gauntlet judge whether a design would do that?**

It uses superposition. In check A5, the function/epitope test of the binder-gauntlet skill from Anthropic's anthropics/life-sciences repository, Claude superposes the natural partner's complex onto each predicted design complex. Two things are reported: steric clash between the design and the partner, and the fraction of the partner's footprint (the target surface it contacts) that the design covers. These lead to a call of "predicted blocker: yes/no".

The two measures do not carry equal weight. The skill states that footprint overlap alone is weaker evidence than clash.